**Q: Which overall looks does Anthropic's frontend-design skill say AI-made pages tend to fall into?**

The frontend-design skill in anthropics/claude-plugins-official lists five traits that it says AI-generated design clusters around "right now". The first three are visual looks:

1. A warm cream background (near #F4F1EA) with a high-contrast serif display and a terracotta or warm-clay accent, often near #D97757. The skill identifies that color as Anthropic's own Claude-interaction accent, which is why it reads as a tell on a user's brief.
2. A near-black background with a single bright acid-green or vermilion accent.
3. A broadsheet-style layout with hairline rules, zero border-radius and dense newspaper-like columns.

The remaining two traits are the SaaS-card kit and template chrome.